**Limiting where Claude's shell commands write and connect**

A developer who wants Claude's shell commands kept away from arbitrary file locations and arbitrary websites is looking for a restriction on both writes and network access. Claude Code provides that through Bash sandboxing. Once the feature is turned on, Claude's shell commands run in a sandbox, and the sandbox decides which paths accept writes and which websites or servers, known as hosts, can be contacted.